**Where a plugin's listing description comes from**

The description on a listing in the Claude plugin directory is the plugin's own README. A submission can't go ahead until the plugin folder holds one with 40 words or more, preferably in a file called `README.md`. A README made mostly of code samples can fall short, because text in code blocks doesn't count toward the 40. The developer portal's validation blocks these cases under the titles **README missing** and **README too short**.